Once a bike-share operator connects its analytics database mid-chat, the company's internal assistant should be able to run SQL against it. The developer has the tool's name, description and schema ready but isn't sure how to nest them inside a message.

In Claude's Messages API, with the `inline-tools-2026-09-15` beta header, the nesting has three levels. A `tool_addition` block goes in the `content` of a `role: "system"` message. Its `tool` object has `type` set to `tool_definition`, which marks a tool sent by value. The complete tool sits under the `definition` key.

```json
{
  "type": "tool_addition",
  "tool": {
    "type": "tool_definition",
    "definition": {
      "name": "db_query",
      "description": "Run a read-only SQL query against the analytics database.",
      "input_schema": {
        "type": "object",
        "properties": { "sql": { "type": "string" } },
        "required": ["sql"]
      }
    }
  }
}
```

This beta shape makes `db_query` callable from that message onward, while `tools` stays as it was sent.